Ravi's integration code decides what went wrong by looking only at the HTTP status when it removes a team's Claude Code configuration. Two different failures both arrive as `400`, and his logs can't distinguish them.

The Delete RBAC Group Claude Code Managed Settings endpoint puts a more precise code in the response body, at `error.details.error_code`. Reading that field separates, for instance, `cmek_key_disabled` from `settings_history_limit_exceeded`, which share status 400. The endpoint can also return the general HTTP errors that any Claude API method may return, so Ravi's handler needs a fallback branch for those.

The endpoint is `DELETE /v1/organizations/claude_code/managed_settings/rbac_groups/{rbac_group_id}` in the Claude Code Managed Settings API, which is in beta and available to Claude Enterprise organizations only.